A mobile developer is rendering past chats between field technicians and an agent. His code assumes every message from a technician is a plain string with a timestamp, and it breaks on a message containing a photo.

In the Claude API's Managed Agents sessions (beta), what a person says is recorded as a `user.message` event. It has a unique `id` and a `content` field that is an array of blocks. Each block can be text, an image, a document or a redacted block, so the renderer should loop over the array and handle all four kinds.

The `processed_at` timestamp marks when the agent finished processing the message. It is optional and nullable, so his code must tolerate a missing or null value. The List Events endpoint retrieves just these events:

```
GET /v1/sessions/{session_id}/events?types[]=user.message
```